One sentence can be enough to point Claude's tone and behavior at a particular job. A team building a programming help tool on the Claude API might write "You are a helpful coding assistant specializing in Python." and place it in the system prompt. Even at that length it has an effect with current Claude models, a group that covers Claude Haiku 4.5 as well as Claude 4.6 and later models. The technique is known as giving Claude a role.